**Preserved thinking's platform rule for model pairs**

Preserved thinking handles model switches the same way on every platform. If one Claude model reads the `thinking` blocks of another, it does so wherever both models are offered, Amazon Bedrock and Microsoft Foundry included. Two conditions apply: the platform has to offer both models of the pair, and the preserved-thinking account rules remain in force. Any list that limits a pair to named platforms is out of date.